# Contenta Converter: A Claude Marketplace Plugin for Local Image Work

Contenta Converter is a plugin in the Claude marketplace that puts the Contenta Converter program within reach of an AI agent on a Windows PC. The work happens on the user's own machine. The listing says the plugin "Runs locally on your files," and it marks the Contenta Converter item in its contents as one that "Runs on your computer."

## What the listing says it does

The marketplace listing names six areas of work:

- batch image conversion, meaning many images converted in one job
- resizing
- effects
- metadata
- PDF albums
- slideshows

The listing gives the format coverage for this work as "100+ image formats."

## What comes with it

Two items appear under the listing's "What's included" heading. The first is Contenta Converter itself. The second is contenta-image-processing, a component that converts, resizes, watermarks and tags images. It performs these four operations through the Contenta Converter CLI (command-line interface), whose command is `contenta`.

The two descriptions overlap without being identical. Conversion and resizing appear in both the plugin's overall summary and the description of contenta-image-processing. Effects, metadata, PDF albums and slideshows are named in the overall summary, while watermarking and tagging are named in the component's description.